**The report builder runs before the results page**

The report builder in the `claude-api` skill's hillclimb tooling produces `report.html` and also writes `trajectory/scores.tsv`. A hand-written results page depends on that second file for its per-case scores, so the builder is run first and the page is generated afterwards. One exception applies: where neither `node` nor `bun` is available to run the builder, per-case scores are computed from `results.jsonl` by the same method.